CLAUDE.md files reach a Claude Code subagent that isn't a fork at startup. The subagent loads every level of the CLAUDE.md hierarchy that the main conversation loads, including `~/.claude/CLAUDE.md`, project rules, `CLAUDE.local.md`, managed policy files, and any `AGENTS.md` files loaded as project instructions. The built-in Explore, Plan, and `web-fetch` agents skip this step, and a subagent whose definition sets `omitClaudeMd` loads at most the managed policy files.